**`meeting_assistant_updated` (MeetingAssistantUpdated object)**

The `meeting_assistant_updated` activity, returned by the Claude API's Compliance endpoint `GET /v1/compliance/activities`, records that the Claude Meetings assistant joined a meeting, did not join it or left it, was asked to pause or resume, or was told whether to treat an external guest as a colleague in the meeting. Its required `action` field names what changed: `joined`, `join_failed`, `ended`, `paused`, `resumed`, `guest_trusted`, `guest_trust_removed` or `unspecified`.